Marisol, the IT lead at a state transportation agency, has just received administrator access to a new Claude for Government deployment. Her director wants to know when staff can start, and she has no list of what comes first.

The tenant setup wizard in Claude for Government is built for her position: a tenant administrator with a new deployment to prepare for the rest of the agency. It takes her through five things that must exist before colleagues can use Claude:

1. A verified email domain.
2. A connection to the agency's identity provider.
3. At least one organization.
4. Seats for that organization.
5. A routing rule, which places people in that organization when they sign in.

Following the wizard in order gives Marisol both the task list and the screens for completing it.